# Reading a CloudFormation stack after an edited EFS deploy command

Enterprise Frontier Safeguards (EFS), in beta, offers customer-owned storage, which keeps a workspace's Sealed Safety Data in a bucket in your own cloud account. For Amazon S3, the **Connect storage** dialog in the Claude Console supplies a setup file and a deploy command, and **Test setup** checks the result. Editing that command can produce the failure "Anthropic could not assume the verify role". This passage covers buckets that have passed the test before, or whose IAM roles lack fixed names such as `anthropic-efs-ingest`.

When the edited value was `RoleDigest` and the deploy used CloudFormation, two fields settle the response. Open the stack that deployed successfully in the AWS CloudFormation console, then read **Created time** on **Stack info** and `BucketName` on **Outputs**.

A creation time matching your first deploy for this bucket means the stack should be deleted. Its bucket and KMS key survive the deletion, so remove the unused bucket, along with any failed stack carrying the name in the dialog's command. Then run that command with the dialog's file.

An older stack that lists a different bucket stays untouched, and you run the dialog's command for your bucket. An older stack that lists your bucket shows that the deploy altered another bucket's stack. Run nothing further, and contact your Anthropic account team at once.

An edited bucket name is a matter to report to the account team.

If both the AWS setup and the command prove correct, look for an AWS organization policy that blocks Anthropic. One such policy can account for all the failed checks, and the setup files then need no change.